**Advisor tool pairings for a Claude Fable 5.2 executor**

The advisor tool, a beta feature of Claude Platform, pairs an executor model, which runs the request, with an advisor model that gives it advice. A Claude Fable 5.2 executor accepts just two advisors: Claude Fable 5.2 and Claude Mythos 5.2. Naming any other model as the advisor returns a 400 error. Claude Opus 5 is more permissive as an executor and takes several advisors, among them Claude Opus 5 and Claude Fable 5.1. When you switch the executor to Claude Fable 5.2, set the advisor's `model` to `claude-fable-5-2` or `claude-mythos-5-2` in the same change.